Deciding which tracked changes belong together in one batch can be done along four lines when Claude reviews a Word file. One is position, such as pages 1-3 and then pages 4-6. Another is difficulty, with simple text replacements handled before complex structural changes. A third is the kind of change, for instance date corrections or party name changes, and the fourth is the document section being amended. These groupings are suggested by the docx skill, which Anthropic's November 19, 2025 article on how to create Skills reproduces as an example.